**The `budget` field on `sessions.create`**

The `budget` field on `sessions.create` sets the spend cap for a Claude Managed Agents session. This Python call (`anthropic>=0.121.0`) caps a session at ten cents; `analyst` and `env` are an agent and an environment created earlier.

```python
session = client.beta.sessions.create(
    agent=analyst.id,
    environment_id=env.id,
    budget={
        "type": "limit",
        "max_list_cost": {"currency": "USD", "amount": "10"},
    },
    initial_events=[
        {
            "type": "user.message",
            "content": [{"type": "text", "text": "Write a competitive landscape brief."}],
        }
    ],
    betas=["managed-agents-2026-04-01"],
)
print(session.budget.max_list_cost)
```

The returned session exposes the configured cap at `session.budget.max_list_cost`.